The newest hire at a board-game publisher has been assigned to connect a rules-explainer service, running on Kubernetes, to the Claude API using the pod's own identity. Before starting, she is writing an access request to her manager and needs to list exactly what she must be allowed to do.

Workload Identity Federation (WIF) needs three resources on the Anthropic side:

- A **federation issuer**, which records the cluster's issuer URL and where Anthropic gets the keys to validate token signatures.
- A **service account**, the Anthropic identity that the workload maps to.
- A **federation rule**, which matches the token's `sub` claim and audience and targets that service account.

Her request should ask for permission to create service accounts, federation issuers and federation rules in the Claude Console for the publisher's Anthropic organization. All three permissions are a prerequisite for the setup.